The data controls API, which is in beta, sets the Cloud Storage buckets and optional Cloud KMS keys of a Google Cloud project for Enterprise Frontier Safeguards (EFS) on Google Cloud's Agent Platform. EFS, also in beta, uses the buckets to hold encrypted copies of covered prompts and responses. Calls to the data controls API go to the Claude API, not to Agent Platform.